Giving up something on cost or latency in exchange for a chance at better task results is the bargain behind splitting work across multiple LLM calls. Better performance is a possibility in this exchange, and nothing promises it. Anthropic's December 2024 Claude Cookbook notebook "Basic workflows" applies this description to all three of the simple patterns it demonstrates with non-production sample code: sequential steps (prompt chaining), concurrent independent subtasks (parallelization) and selection of a specialized path (routing).